The deployment pipeline at a wine distributor runs from a build image whose tools were pinned some time ago. When it tries to install the sandbox part of the agent stack on Google Kubernetes Engine (GKE), the chart rejects the attempt. The build image contains Helm 4.0.0.

For self-hosted Claude Managed Agents 0.20.0, the Helm version matters on GKE 1.36.3-gke.1767000 or later. On those clusters, the sandbox chart can refuse Helm 4.0.0 through 4.1.0, so moving the pin up to 4.1.0 wouldn't help.

Two choices work: any Helm 3 release, or Helm 4.1.1 or later. The distributor should change the pinned version in the build image, and check the laptops of anyone who might run the upgrade by hand, before the maintenance window begins.